**The 256-character limit on a referenced tool name in the Claude Messages API**

Up to 256 characters, and no fewer than one, may appear in the `tool_name` string of a tool reference in the Claude Messages API. Spaces, dots and other punctuation are excluded, because the regular expression below accepts nothing except letters, digits, hyphens and underscores. The object that carries this field has the type value `"tool_reference"` and is named `ToolReferenceBlock`.

```
^[a-zA-Z0-9_-]{1,256}$
```